A Claude API Workspace and its storage have to agree on their user profile, either by sharing the same one or by both having no profile. A profile on only one side breaks this rule, and so do two different profiles. When the storage and the user profile disagree, Update Workspace fails with HTTP 400, and the response body's `error.details.error_code` reads `storage_profile_mismatch`.